**Corporate record versus work product in `/written-consent` output**

The `/written-consent` skill, found in the corporate-legal plugin of Anthropic's claude-for-legal repository, drafts the unanimous written consents that boards and committees use in lieu of a meeting. It sorts what it produces into two kinds of material and labels them differently.

| | The consent as circulated | Drafting notes, signatory tracker, analysis |
|---|---|---|
| How the skill classes it | Corporate record once executed, not privileged | Work product |
| Work-product header | Not applied | Prepended |

The header is a label taken from the `## Outputs` heading of `~/.claude/plugins/config/claude-for-legal/corporate-legal/CLAUDE.md`, and its wording differs by user role. The skill's templates show it as a placeholder:

```
[WORK-PRODUCT HEADER — per plugin config ## Outputs — differs by role; see `## Who's using this`]
```

The signatory checklist sits on the work-product side and opens with that header. It names each director required for unanimous consent, using the board composition stored in the same CLAUDE.md file. Below the names it records conflict disclosures, which read either as none or as a director's disclosed interest with a prompt to confirm whether recusal or disclosure is appropriate. Its last line holds the state-law notice rule, confirmed or marked to confirm.

The consent draft carries a different marker, and only temporarily. A separate pre-execution note is prepended to it and removed before anyone signs. According to that note, the document is a draft for attorney review and not an executed consent, and a licensed attorney reviews it, edits as needed and takes professional responsibility before it goes out. The note ends: "Do not circulate for signature unreviewed."